**After I point my Managed Agents callers back at the old version, how do I confirm the rollback actually fixed things?**

Rerun the cases that regressed against the old version and check that the score returns to its earlier level. In the Claude Cookbook Managed Agents prompt versioning tutorial (April 7, 2026, default model `claude-sonnet-5-5`), billing tickets had dropped to 2/5 under version 2. The tutorial's `triage` helper opens a session pinned to a given version and returns the agent's JSON verdict. In Python:

```python
billing = [t for t in tickets if t["team"] == "billing"]
rerun = [triage(version=1, ticket=t).get("team") for t in billing]
print(f"billing tickets via version=1: {rerun.count('billing')}/{len(billing)} correct")
```

The rerun printed 4/5 correct, matching version 1's original billing score.